# Self-Test: True or False on MCP Tunnel Security

Each statement concerns MCP tunnels on Claude Platform, a research preview feature. "Upstream MCP servers" are the MCP servers behind a tunnel.

**1. A broad range in `upstream.allowed_ips` is a good choice because it leaves room for growth.**
False. That setting is the proxy's primary SSRF (server-side request forgery) defense, and it should contain the smallest CIDR ranges covering your MCP servers.

**2. Transport authentication makes OAuth on the upstream servers redundant.**
False. Every upstream server should require OAuth, following the MCP authorization spec. It adds defense in depth beyond the tunnel's transport authentication and permits authorization per user at the data layer.

**3. Enabling SSO for the organization helps protect a tunnel.**
True. Admins manage tunnels, federation rules and service accounts in the Claude Console, and SSO puts those admins under the identity provider's session controls.

**4. When the tunnel token, TLS keys or proxy host may be compromised, the first move is to contact support.**
False. Stopping the tunnel stack comes first. After that, detach the upstream MCP servers, archive the tunnel, and then report to Anthropic support. The last two steps are re-provisioning a fresh tunnel while rotating OAuth tokens that the affected servers issued, and reviewing logs before service is restored.

**5. Detaching upstream servers during a breach only involves Managed Agent sessions.**
False. Removing the servers from the Managed Agent sessions that use them is half of it. Their URLs must also be dropped from the `mcp_servers` block of Messages API requests.